**`ChatOptions` in the C# MCP client**

`ChatOptions`, a Microsoft.Extensions.AI type, carries the request settings of the C# example client for the Model Context Protocol (MCP). The client sets two properties. `MaxOutputTokens` is `10000`, and `Tools` is filled with `[.. tools]`, where `tools` is what `ListToolsAsync()` returned from the connected MCP server. This is how the server's tools are passed to Claude.

```csharp
var tools = await mcpClient.ListToolsAsync();

var options = new ChatOptions
{
    MaxOutputTokens = 10000,
    Tools = [.. tools]
};
```